# Reading guide: is this Streamable HTTP traffic legacy or modern MCP?

The MCP Inspector can inspect the same HTTP URL as a legacy server (before the 2026-07-28 revision of the Model Context Protocol) or as a modern one (as of that revision). The traffic differs by era, and the questions below help you judge whether what you observe is expected.

**Did a standalone `GET` stream open after `initialize`?** That is legacy behavior. The stream carries notifications that belong to no request. A modern connection never opens it.

**Is there an `Mcp-Session-Id` header?** A legacy Streamable HTTP server may assign a session id and carry it there. The client ends that session with an HTTP `DELETE`.

**Did disconnecting send no `DELETE`?** On a modern connection that is correct. Modern connections are sessionless and per-request, so the client SDK has no session id to tear down and the disconnect stays local.

**Did cancelling a running tool call send `notifications/cancelled`?** Over Streamable HTTP, that marks a legacy connection. A modern Streamable HTTP connection closes the request's own SSE response stream instead. The test does not work for stdio, where both eras send the notification.

**Is the `GET` stream missing on a legacy connection?** Check **Suppress Notification Stream** in **Server Settings**. The option skips that stream so that a server unable to serve a second concurrent request can be inspected. It is legacy-only and has no bearing on modern connections.

For a direct answer, the Inspector shows the negotiated era in **Connection Info** and as a badge on the **Protocol** tab's Messages header.